An engineering manager reading about the April 2026 redesign of the Claude Code desktop app asks why Anthropic rebuilt the interface at all, since his team already had a working tool. Anthropic's stated reason was a change in how agentic work happens. For many developers, the company said, the pattern is no longer typing one prompt and waiting for the answer.

Anthropic's example was a developer who kicks off a refactor in one repo, a bug fix in a second and a test-writing pass in a third. That developer checks each one as results come in, steers when something drifts, and reviews diffs before shipping. Anthropic summed up the role it designed for as "many things in flight, and you in the orchestrator seat." The redesign, released on April 14, 2026, was built around that view of the developer as orchestrator.